A referee with access to just one file, and not even to the working notes, is the reader that `/math-proof:solo` assumes. For that reason this Claude Code skill from Anthropic's math-proof plugin requires each supporting argument to appear in full inside `DIR/proof.md`, where DIR is the run directory. The file is due once the problem is solved or no further progress can be made. In the skill's words, "A partial answer is much more useful than none."